**When your own Claude Code marketplace is the right tool**

A self-made plugin marketplace, meaning a directory or repository whose `.claude-plugin/marketplace.json` file lists Claude Code plugins, serves an audience that you pick. Typical audiences are your team or your organization. The marketplace lets those people install your plugins, and it keeps delivering your updates to them afterward. Because you maintain the catalog yourself, you control what it lists. Create one when both the chosen audience and the ongoing updates matter to you.